**Every OAuth setup I've done needed a pre-registered client or a dynamic registration endpoint. I need one of those for Claude to sign in to my MCP connector, right?**

Not if your authorization server supports a Client ID Metadata Document (CIMD), defined in draft-ietf-oauth-client-id-metadata-document. With CIMD, Claude's `client_id` is an HTTPS URL. Your authorization server fetches that URL during `/authorize` and reads Claude's registration details from the document it returns.

As a result, you don't register Claude ahead of time, keep a client database, or run a Dynamic Client Registration (DCR) endpoint. Your authorization server metadata does have to advertise support: Claude normally selects CIMD only when it sees both `client_id_metadata_document_supported: true` and `"none"` in `token_endpoint_auth_methods_supported`.